**Why does my code execution result have no readable output?**

*My Go service handles `anthropic.CodeExecutionToolResultBlock` from the Claude API. Sometimes I get an exit code but nothing usable in stdout. Did the run fail?*

Look at `b.Content.Type` first, because the result may be encrypted. The Anthropic Go SDK needs three branches for this block. Type `"code_execution_result"` has a readable `Stdout` and a `ReturnCode`. Type `"encrypted_code_execution_result"` has no readable stdout, though `ReturnCode` and `Stderr` remain available. Any other type is an error, reported in `b.Content.ErrorCode`.

```go
case anthropic.CodeExecutionToolResultBlock:
    switch b.Content.Type {
    case "code_execution_result":
        fmt.Println("stdout:", b.Content.Stdout, "exit:", b.Content.ReturnCode)
    case "encrypted_code_execution_result": // no readable stdout
        fmt.Println("encrypted output, exit:", b.Content.ReturnCode, "stderr:", b.Content.Stderr)
    default:
        fmt.Println("error:", b.Content.ErrorCode)
    }
```

Here `b` comes from a type switch on `block.AsAny()` for each block in `response.Content`.